A Claude Console API key makes a Claude Code session ineligible for the HIPAA configuration, and federation credentials do the same. Sessions authenticated either way belong to a Claude Console organization, which has its own agreement and settings. Claude Code remains usable with these credentials, but it applies the HIPAA configuration only when a developer signs in with a Claude Enterprise account and connects directly to the Claude API.